For the shape of a Claude Managed Agents API call, the official docs and cookbooks always have the final word over community material. A third-party onboarding repo, a Substack post or a blog tutorial may add colour, but none of them settles what an API looks like. Claude receives this instruction from `examples-bank.md`, the examples bank inside Anthropic's launch-your-agent skill for Claude Code.